**agents-md mod: path comparison by spelling**

The agents-md mod, which lets Claude Code load `AGENTS.md` as project instructions, compares paths by their spelling. Claude Code's engine goes a step further for `CLAUDE.md`: before it decides whether a file is inside the working directory, it resolves a symlinked alias of that directory. The mod's README counts this among its remaining differences from `CLAUDE.md` handling, in the modes `claude-md-or-agents-md` (the default) and `claude-md-and-agents-md`.